First-time setup of Claude Models on Google Cloud (Anthropic managed) creates a new Anthropic organization. It is separate from any organization the company already has. Existing workspaces and Claude Console settings do not carry over to it. Files, skills, batches and Managed Agents resources created earlier remain in the old organization and do not move with the setup.